Letting Claude for Government members create designs or slide decks in Claude Desktop is a job for a tenant administrator or organization owner. That person opens the admin portal at **Settings > Config** and finds **Product availability > Artifact types**. Two entries there control the beta: **Design** and **Slides**. Expanding one, turning on its switch, and clicking **Save changes** enables that type, and the same steps must be done again for the other type if both are wanted. Members need Claude Desktop 6.6395.0 or newer.